A backend developer integrates with a shipping service that expects its key inside the request payload. His colleagues' integrations send keys in headers, so he wants to confirm where his stored credential's secret actually gets filled in.

The answer is in `auth.environment_variable.injection_location`, part of the `anthropic_beta_vault_credential` data source in the Anthropic Terraform provider (public beta). That data source reads a credential stored in a vault, and `injection_location` describes where in the outbound request the secret value is substituted. It has two read-only Boolean attributes. `body` tells whether the placeholder is substituted in the request body. `header` tells whether the placeholder is substituted in request header values.

```hcl
output "substituted_in_body" {
  value = data.anthropic_beta_vault_credential.shipping.auth.environment_variable.injection_location.body
}
```

For a key that travels in the payload, `body` is the attribute he checks.